A shared spreadsheet is how a film production studio tracks Claude's configuration across its Slack channels. Each row guesses at what is in effect, and the developer who maintains it no longer trusts the row for the post-production channel.

The Claude Tag API can answer the question directly. Reading what applies in a channel returns each setting and shows where it comes from. That covers both things the spreadsheet tried to record: what is in effect for the post-production channel, and the origin of each setting. When debugging, this is the check for the present state. The separate question of which settings a change touched is answered by the Claude Tag Activity Feed events.

The API is in beta and available to Claude Enterprise organizations only. Requests carry an Enterprise Admin API key in the `x-api-key` header, plus the beta header:

```text
anthropic-beta: experimental-claude-tag-2026-10-21
```